The `speed` field inside a response's `usage` object states which speed a Claude Messages API call actually ran at: `"fast"` for fast mode or `"standard"`. With the Anthropic Python SDK it is read as an attribute of the response, as in this Claude Opus 5.5 example, which requests fast mode and then prints the result.

```python
client = anthropic.Anthropic()

response = client.messages.create(
    model="claude-opus-5-5",
    max_tokens=1024,
    speed="fast",
    messages=[{"role": "user", "content": "Hello"}],
)

print(response.usage.speed)  # "fast" or "standard"
```